**I assumed only the runner process talks to the outside world. Can I leave session containers' outbound traffic open, or block it completely?**

Neither. A Claude Code self-hosted environment, in public beta on Team and Enterprise plans, runs cloud sessions on runners inside your network. Both the runner and the session child processes it spawns make outbound connections, so a total block won't work. Open egress is the wrong choice too, because session code is model-directed and can attempt connections to arbitrary hosts.

Restrict session-container egress to the hosts in the network requirements, such as `api.anthropic.com` and your git host, plus the specific internal services that sessions need to reach. Behind a self-hosted Agent Proxy, narrow it further to the runner egress rule, which replaces that host list.